**Added-host-only correction for MCP tunnels on Docker Compose**

An added host, meaning a Docker Compose host added from the first host of a Claude Enterprise MCP tunnel, gets a shorter fix when it alone has the wrong domain or ID and setup issued the server certificate. Don't remove the stored domain or rerun setup. On that host, correct `.env`, and store a connect token if the ID is new. Then copy the first host's certificate to that host only, which applies the change. Research preview tunnels need release 3.0.0 or later.